`url_sources`, `allowed_domains` and `max_uses` are web fetch tool parameters on Claude Platform that help when data exfiltration is a concern. `url_sources` can stop client-side tool results from counting as a place where fetchable URLs come from. `allowed_domains` confines fetches to known safe domains. `max_uses` limits how many fetches happen in a turn, although with Resumable Messages (beta) a turn resumed with a resumption token can exceed it. A fourth option is to disable web fetch entirely.